**Q: I'm fairly new to Anthropic's TypeScript SDK. Our team wants to add a plugin to our organization from code, look it up later, and change it when needed. Where would I find that?**

All three operations are on `client.organization.plugins` in the Anthropic TypeScript SDK, and each one returns a `Plugin`:

```ts
// POST /v1/organizations/plugins
await client.organization.plugins.create({ ...params });

// GET /v1/organizations/plugins/{plugin_id}
await client.organization.plugins.retrieve(pluginID, { ...params });

// POST /v1/organizations/plugins/{plugin_id}
await client.organization.plugins.update(pluginID, { ...params });
```

`create` takes only a params object. `retrieve` and `update` take the plugin's ID first and a params object second. If you watch the HTTP traffic, you will see that `update` is a POST, like `create`. The difference is the path: an update goes to the individual plugin's URL, which ends in the plugin ID.